`root-cause-capa` holds the second position in two of the skill chains of the Claude for Manufacturing plugin. In Chain 2, inspection to CAPA (corrective and preventive action), it follows `ncr-writeup`, and the chain closes on the 8D report and its redacted customer pack. In Chain 5, supplier escape to alternate source, it emits the supplier-caused flag, which triggers the `supplier-quote-request` skill.